Rafael maintains a legacy billing system and likes his Claude Code conversations to run close to a million tokens before compacting. When the one-time prompt **Autocompact now defaults to 400k tokens** appears, he wants to avoid the 400K default. The prompt decides which of his native 1M models use `auto`, the per-model auto-compact window that is 400K on current native 1M models such as the Fable models and Opus 4.7 and later. **Keep** fits him: his saved sizes stay, and models in his `/model` picker that were on `auto` get 1M saved. The choice doesn't reach future releases. When he switches to a model version released later, he has no saved size for it, so on a 1M model he would run `/autocompact 1M` again to use the full window.